**Flexibility on one side, data protection on the other**

Defending operational flexibility and protecting data are the two different goals an organization can have when it reviews a Data Processing Agreement. The first applies to an agreement received from a customer; the second applies to one sent to a vendor, where the data at stake belongs to the organization and to its customers. One playbook serves both cases, read from opposite rows, and the resulting reviews are nearly opposite. This framing comes from the `dpa-review` skill of the privacy-legal plugin in Anthropic's anthropics/claude-for-legal repository.